**How do I see whether the Analytics API is on, and whether our people can send Workbench ratings to Anthropic?**

Both are Boolean entries in the `settings` array returned by the Compliance API's effective organization settings endpoint, `GET /v1/compliance/organizations/{organization_id}/settings`.

`analytics_api_enabled` tells whether the Analytics API is on. Its admin setting label is "Analytics API", though labels can change and can differ between organizations.

`api_workbench_feedback_collection_enabled` tells whether members of a Claude Console organization can rate responses in the Workbench and share that feedback with Anthropic.

The values are the enforced state after all policies are applied, which may differ from the admin console's configuration. If the organization's administrators cannot change one of these settings, the endpoint omits it from the list.